Control your Mac, a plugin on the Claude marketplace, comes with a suggestion for how to use it. Its listing says: "Try asking Claude to do things on your Mac, like controlling applications or changing system settings." The plugin carries out such requests by executing AppleScript commands with `osascript`, the mechanism it uses to automate tasks on macOS.